Race results for a cycling league get entered by a bot that moves the mouse through timing software. The developer wants one configuration for Claude Fable 5.2 that runs on both the first-party Claude API and Amazon Bedrock, without a branch per platform.

Computer use, the client-implemented tool behind the bot, has several versions. Claude Fable 5.2 and Claude Mythos 5.2 handle them this way:

- `computer_toolset_20260801` is accepted wherever computer use is offered.
- `computer_20251124` is rejected everywhere except Amazon Bedrock.
- `computer_20250124` is rejected everywhere.

The toolset is therefore the version that serves both targets. A test that passes on Bedrock with `computer_20251124` proves nothing about the Claude API, where Claude Fable 5.2 rejects it. Any leftover `computer_20250124` configuration has to be replaced on every platform, Bedrock included, and the same advice applies to Claude Mythos 5.2.